Two editors at a publishing house gave Claude similar file-conversion jobs in the Claude tab, both in **Manual** mode. On the freshly updated laptop, one shell command was stopped. On the older laptop, every command ran with no check and no prompt, and its owner asked IT why.

The Claude Desktop version explains the difference. On an LLM gateway, versions earlier than 19.28495.1 run shell commands in Claude tab sessions in **Manual** mode with no review and, by default, no approval prompt. From 19.28495.1, such sessions ask the model provider behind the gateway to review shell commands and the sub-agents that Claude starts, and a flagged command doesn't run.

To get the review on the older laptop, IT updates it to 19.28495.1 or later and leaves **Server-side Auto mode checks** on. With that setting off, newer versions also run these commands unreviewed.